On his first day using Claude at a logistics company, a dispatcher named Ravi tries to link his work email and files. The attempt ends with this message:

"Your Microsoft Entra admin needs to grant consent for Microsoft 365."

He retries twice and sees the same text. The message comes from the Microsoft 365 connector, and the fix isn't something Ravi can do alone. For a work or school account, the connector needs approval for the company's Microsoft organization on every Claude plan. Ravi should contact a Microsoft Entra administrator and ask them to approve the connector in Microsoft Entra. After they approve it, he connects again: he opens claude.ai/customize/connectors, selects **Microsoft 365**, selects **Connect** or **Add**, and signs in with his work account.